Requiring exactly one tool call from the Claude Python SDK takes a model with forced tool use, since models without it answer the `any` type with a 400 error. The request below uses an `Anthropic()` instance named `client`:

```python
response = client.messages.create(
    model="claude-opus-5",
    max_tokens=1024,
    tools=tools,  # tool definitions
    messages=messages,  # the conversation
    tool_choice={"type": "any", "disable_parallel_tool_use": True},
)
```

The model ID in it belongs to Claude Opus 5, which supports forced tool use.